A security reviewer asks a colleague why anyone would track numeric identifiers for plugin publishers when the username is right there in each listing's URL.

The README for the `owner-liveness-sweep` action in anthropics/claude-plugins-community gives the reasoning. It explains that GitHub account ids are stable for the life of an account. So when a login resolves to an account id other than the one recorded in the committed baseline, the login was released and then re-registered. The name in the URL looks unchanged, but a different account now holds it. That is why the sweep stores account ids per owner and compares them, flagging a mismatch as `identity_changed`, a finding that fails the run and calls for review of every entry under that login before further bumps.